**Handover letter: taking over Claude Tag administration**

Welcome to the team. You are inheriting our automation for Claude Tag, the claude.ai product that our staff use in Slack. Set aside what you know from the Claude Console: Claude Tag is unrelated to it, and to Claude Platform organizations, workspaces and API usage. Our scripts manage Claude Tag in Slack through the Claude Tag API, which is in beta and available only to Claude Enterprise organizations such as ours.

**Getting a key.** Ask the primary owner, who creates an Enterprise Admin API key in claude.ai under **Organization settings > API**. The key has to belong to our Claude Enterprise organization as a whole. Please don't try one from the Claude Console, because the API won't accept it.

**Saying which scopes you need.** There are two, and nothing else grants access. `read:claude_tag` opens every `GET` endpoint, and `write:claude_tag` opens every `POST` and `DELETE` endpoint. Our nightly job reads first and then makes changes, so its key holds both: write access doesn't include reads. A write-only key does still get the changed resource back in the response to its own change.

**Requests that you can't script.** Colleagues will ask for these, and each one is handled in claude.ai:

- connecting or disconnecting a Slack workspace or Enterprise Grid
- managing Claude Tag spend limits
- deleting a Claude Tag Bundle
- changing the organization's Slack defaults, found on the **Slack** page in Claude Tag settings
- changing any Claude Tag setting outside the six that the API covers

Those five are examples of what stays in claude.ai, so other tasks may belong there too.